**Visibility settings for Claude Enterprise groups**

Visibility settings determine what members can see and do with a group, which by default appears only on admin surfaces in a Claude Enterprise organization. There are three settings. "Discover this group" lets members find the group by name, without exposing its members, spend limits, or role assignments. "Share resources with this group" lets members share resources such as projects, skills, and plugins with it. "See group members" shows who belongs, by name and email address. Admins set them when creating or editing a group.